An IT project lead, Grace, has drafted a schedule for bringing merged chat and Cowork to her Claude Enterprise organization. She put the security sign-off last.

The recommended rollout of unified Claude, the experience that makes chat and Cowork one, reverses that. It has four stages:

1. Security review.
2. Check settings.
3. Pilot with a small test group during the review.
4. Whole organization.

The security review starts first because it takes the longest. Grace begins it by sharing the admin setup guide and security best practices with IT, security and procurement. If a review of Cowork in the cloud is already underway, it carries over.

Organizations using zero data retention for Claude Code, the HIPAA-ready configuration, or customer-managed encryption keys can't adopt unified Claude yet, so the plan doesn't apply to them.